**Q: New to this. I saw "inference hooks" mentioned for Claude Enterprise. What do companies typically use them for?**

Three common uses are data loss prevention, real-time transcript archival, and enforcing an organization's own policies.

All three build on the same mechanism. When inference hooks are on, Claude sends every prompt to a server the organization hosts before it starts generating a response. The server checks the prompt against the organization's policy and answers allow or deny. The feature is generally available to Enterprise plans. Whichever use you have in mind, review the "Failure handling" setting, because by default a request proceeds unchecked if the server is unreachable, returns an error, or answers too late.